Swiping sideways through a carousel, panning a map, and tapping a button all behave as usual inside an inline MCP App in Claude on a mobile touch device. Dragging up or down is different: the chat moves, while the app's content does not receive the gesture. The purpose is to stop a tall widget from holding the user in place, and it follows from the rule that Claude's conversation view owns vertical scrolling there.